Deloitte evaluates code review with cases that contain known defects. This lets it see which bugs a model catches, which it misses, and how often it flags an issue that doesn't really exist. Carl Bennett, CIO of Deloitte Consulting LLP, explained: "If you measure only bugs caught, you can reward a model for raising every possible concern. If you measure only false alarms, a model that says very little can look good while missing important defects." Deloitte found that Claude Opus 5.5 caught more of the known bugs while giving reviewers less noise to work through.